An old session is not automatically safe when you move self-hosted Claude Managed Agents back to an earlier release. Imagine a session that was created a month before an upgrade and ran again the day after it. Its `/workspace` files can be lost if you are redeploying 0.16.x or earlier, because that rollback path puts all sessions that ran after the upgrade at risk, whenever they were created. Give each such session its own `.tar` file containing the workspace files worth keeping.